Voyage AI's binary quantization, available on supported models through `output_dtype`, maps positive values to one and maps zero or negative values to zero. Groups of eight bits are packed into an integer with the leftmost bit as the most significant. Given the bits 0, 1, 0, 0, 1, 1, 0, 1, the packed byte is 01001101. `ubinary` reports it directly as the unsigned integer 77, whereas `binary` uses the offset binary method and reports the signed integer 77 - 128 = -51.